# The MCP Security Interest Group: purpose and shared threat model

The Model Context Protocol (MCP) community has one entry point for security topics that are specific to MCP: the Security Interest Group, or Security IG. By type it is an Interest Group, and its job is to vet and route. Incoming threats, security-relevant proposals and disclosure questions are examined there first, and work that proves valid is passed to the Working Group or SEP (a numbered MCP proposal) that owns it.

So that separate proposals can be discussed in common terms, the Security IG develops and maintains a layered threat model, a shared view of where MCP can be attacked. It spans five areas:

1. Admission and identity
2. Caller governance
3. Runtime behavior
4. Interception and enforcement
5. Auditability

Two of these areas show how the group's work reaches outward. For enforcement, the group is tied to the Interceptors Working Group, because interceptors are the primary point where the runtime security decisions surfaced in the Security IG are enforced. For auditability, the group works on requirements for tamper-evident records that capture what a tool call did and the authority under which it acted. Such records serve compliance and incident review.

The Security IG also writes. It authors and reviews entries in the MCP Security Best Practices guidance, and as part of that work it liaises with outside bodies, OWASP GenAI and CoSAI among them, on content that is specific to MCP.